Ai-jen Poo, the National Domestic Workers Alliance's Co-founder and President, was asked by Anthropic about the organization's bigger goal beyond helping workers negotiate. The conversation centered on Ask Aya, the AI support tool for domestic workers that the alliance built on Claude. Poo answered: "Anybody can get information. It's about what that information leads you to, and what we're trying to lead people to is each other."